Ask Claude in the Claude for Government admin portal doesn't give Claude email addresses. The service replaces each address with a stand-in, including any address that the administrator types, and then shows the administrator the real address in the answer. Other typed words aren't replaced: a name, or an address spelled out in words, is sent as typed.